A Claude Cowork prompt for market sizing can look like this example, which names the market, the analysis and the output files. TAM/SAM/SOM stands for total addressable, serviceable addressable and serviceable obtainable market.

```
I need a market sizing analysis for the enterprise project management software space in North America.

Include TAM/SAM/SOM calculations with your methodology, key market drivers and growth projections, competitive landscape overview, and investment implications.

Output as:

• Executive PowerPoint (10-12 slides)
• Excel workbook with detailed calculations
• Markdown source document with all citations

Source all claims.
```